**Our GitHub Enterprise Server sits behind a firewall. We're moving Claude Code sessions to a self-hosted environment, so can we finally remove Anthropic's IPs from the firewall rules?**

Leave them in place. A self-hosted GitHub Enterprise Server (GHES) instance behind a firewall needs Anthropic's outbound IP addresses allowlisted so that Anthropic infrastructure can reach the GHES host to clone repositories and post review comments.

Running sessions in a self-hosted environment doesn't end that requirement. Code Review still connects from Anthropic's side, and so do hosted pre-session flows such as the repository picker. Those features depend on the allowlist entries wherever the sessions themselves run, so keep the addresses allowlisted after the move.